Amazon Bedrock and the other cloud platforms that offer Claude Opus 5.6 are subject to the model's 30-day data retention requirement, as the Claude API is, with the same exception for organizations eligible for zero data retention. Data retention might have to be turned on there. On Amazon Bedrock specifically, retention that an account has already enabled for another model can apply to Claude Opus 5.6 too. Before switching, check who can use the model in AWS GovCloud (US).